# Upgrade memo: picking the next model for our Amazon Bedrock browser agent

**Current state.** Our price-monitoring agent runs Claude Sonnet 5 on Amazon Bedrock with the browser use tool, the client toolset that lets Claude navigate and act on webpages in a browser we operate. Each Messages API request declares it like this:

```json
{
  "tools": [
    { "type": "browser_toolset_20260801" }
  ]
}
```

**What to check first.** Support for this tool depends on the pair of platform and model. Only select models have it, and each platform has its own list, so a model that works in one place proves nothing about another.

**Candidates.** The Amazon Bedrock list, which is separate from the Amazon Bedrock (bedrock-runtime) list, has ten models:

- Claude Opus 4.8, Opus 5 and Opus 5.5
- Claude Sonnet 5 and Sonnet 5.5
- Claude Haiku 5.5
- Claude Fable 5 and Fable 5.1
- Claude Mythos 5 and Mythos 5.1

Claude Sonnet 5.6 was proposed, but it is ruled out. It supports browser use on the Claude API and is missing from the Amazon Bedrock list, as are Claude Opus 5.6, Fable 5.2 and Mythos 5.2. A second proposal, rebuilding the agent on Claude Managed Agents, fails as well: the browser use tool is offered through the Messages API and is not available there.

**Effect on tokens.** Declaring the toolset with its default members costs about 6,670 input tokens per request on Claude Sonnet 5. Every other supported model, Claude Sonnet 5.5 included, uses about 6,610. The move therefore trims roughly 60 tokens of definition overhead from each request.

**Recommendation.** Evaluate Claude Sonnet 5.5, which keeps us on Amazon Bedrock and on the Messages API.